**What a null dimension means in a usage row**

The Claude API's Get Token Usage By Dimension endpoint, `GET /v1/organizations/analytics/usage`, returns rows whose `group` object holds the dimension values that the usage is broken out by. The endpoint is in beta, accepts an API key with the `read:analytics` scope or an Admin API key, and is unavailable to organizations with HIPAA readiness enabled. A dimension field is populated only when its name appears in `group_by[]`. When the dimension was requested and the field is still null, the meaning depends on the field.

`service_tier` names the tier at which the usage was served: `batch`, `flex`, `flex_discount`, `priority`, `priority_on_demand` or `standard`. Some usage has no tier at all, code execution being one example, and it reads null.

`session_id` identifies the Claude Managed Agents session that incurred the usage. Everything that ran outside a managed session falls under null.

`slack_channel_id` gives the Slack channel where the usage originated, and its null has three causes. The usage may have happened outside Slack. It may be Claude Tag usage (Claude Tag is the Claude product in Slack) for which no channel was recorded. Or it may predate the time when channel attribution was enabled. A null channel therefore does not prove that the usage came from outside Slack.

`workspace_id` depends on the kind of organization. For a Claude Platform organization, the default workspace appears with a tagged workspace ID like any other workspace. A Claude Enterprise organization has only one workspace, its default, and usage there reports a null `workspace_id`.